**All our self-hosted Claude Managed Agents sandbox objects are rewritten as `v1beta1`. Is touching the CRD status really necessary, and is it per namespace?**

It's necessary, and it's once per GKE cluster. Step 5 of the move from the Agent Sandbox `v1alpha1` API records `v1beta1` as the only stored version. Without it, later GKE versions refuse new sandboxes.

```bash
kubectl patch crd sandboxes.agents.x-k8s.io --subresource=status \
  --type=merge -p '{"status":{"storedVersions":["v1beta1"]}}'
```

Run the same patch for `sandboxclaims.extensions.agents.x-k8s.io`, `sandboxtemplates.extensions.agents.x-k8s.io` and `sandboxwarmpools.extensions.agents.x-k8s.io`.

Be certain first that step 4, storing every object as `v1beta1`, is finished, because Kubernetes doesn't verify it. Any object that you overlooked can't be read or deleted once `v1alpha1` is gone.